An IT administrator at a logistics company has been told that none of the firm's two hundred developers may let a classifier approve Claude Code's actions for them. Her first idea was to email everyone a snippet to paste into their own configuration.

The mode in question is auto mode, and the Claude Code key that blocks it is `disableAutoMode`. The key is valid in all four kinds of settings file: user (`~/.claude/settings.json`), project (`.claude/settings.json`), local (`.claude/settings.local.json`) and managed. An emailed snippet would land in a file each developer controls, though. Managed settings are the ones the organization deploys, and users can't override the key there, which makes them the most useful place for it.

She adds this to `managed-settings.json`:

```json
{
  "disableAutoMode": "disable"
}
```